**The Zoom Probe SDK in the Zoom plugin for Claude**

Anthropic's knowledge-work-plugins repository on GitHub includes a partner-built Zoom plugin, a Claude plugin for planning, building and debugging Zoom integrations. According to its README, the plugin helps choose the right Zoom surface, shape implementations, debug failures and route into the right Zoom references, without making the user read the whole doc tree first.

One of the folders under the plugin's `skills/` directory is `probe-sdk`, which covers the Zoom Probe SDK. The skill's overview describes Probe SDK as a web diagnostics SDK, that is, a software development kit for running checks on the web. It is used to validate three things: media devices, network quality and browser capability. The timing is part of the description, because these checks take place before meeting or session workflows.

The overview file, `probe-sdk.md`, is short. It defines the SDK in one sentence and tells readers to start at `SKILL.md` for full documentation and navigation. It then lists quick links to seven documents, among them an architecture and lifecycle page at `concepts/architecture-and-lifecycle.md` and a troubleshooting page at `troubleshooting/common-issues.md`.

The plugin also offers explicit slash workflows implemented as skills. For example, `/build-zoom-meeting-app` builds an embedded or managed Zoom meeting flow, and `/build-zoom-bot` builds bots, recorders and real-time meeting processors.